**Seeing the approach before the work begins**

Nnamdi is a senior developer about to restructure a billing module that many other parts of the application depend on. He has been opening every request to Claude Code with "tell me what you intend to do first," because he wants to judge the approach before anything starts.

Plan mode is the Claude Code feature for changes that someone wants to review first. In this mode Claude reads files and proposes a plan before starting the work. Nnamdi launches it from the shell:

```bash
claude --permission-mode plan
```

To confirm that the mode is active, he looks at the status bar, which shows `⏸ plan mode on` for as long as plan mode is on. He can then describe the restructuring and read the plan that Claude proposes.